**Q: Our admin approved the Claude app in our Slack, and I figured that was it. Is there something else we need so Claude actually answers people in the workspace?**

Yes, the next step is to set up Claude Tag. Installing the Claude app adds it to Slack, but setting up Claude Tag is how you get Claude to answer in the workspace. Claude Tag is the current product for Claude in Slack. It gives your team one Claude identity, which an admin sets up once for everybody.

Check your plan before you begin, because Claude Tag is available on Team and Enterprise plans. Until an organization connects the workspace to Claude Tag, mentioning or messaging @Claude returns a reply that the workspace isn't set up for it.